**How to continue after adding a Linked billing button to a web page**

These steps are for a web app that uses Linked billing in Claude Platform OAuth. The service is in beta, so endpoints, parameters and behavior can change.

1. **Check the button's look.** Only two aspects of a Claude button's appearance may change: its size, and the choice between the light and the dark version. Adding the `claude-button-dark` class beside `claude-button` on the element gives the dark version. To resize the button, edit only the `font-size` line in Anthropic's button CSS, and leave the size inside the `font` line alone.

2. **Check the Content Security Policy.** The logo is inside the button's `<a>` element, so the button needs no Anthropic host in the policy. A route that needs a form submission, such as a `POST`, takes a `<button type="submit" class="claude-button">` inside a form instead. In that case, a policy with a `form-action` directive must include `https://auth.claude.com`, because the route redirects there.

3. **Manage the app itself.** An app that uses Linked billing accepts test users and can be published. Changing the app and deleting it are also possible. Anthropic's guide "Test and publish your app" covers adding test users, publishing, changing and deleting.

4. **Prepare for customer questions.** With Linked billing, your customers encounter an approval page, spend caps and emails. Anthropic documents each of these in "What your customers see" so that you, as the app developer, can support those customers. Give that guide to whoever answers your support requests.